The Tella connector, an integration that brings a user's Tella video library into Claude, includes a clean-up feature for recordings. Its marketplace listing names the feature "Clean up recordings." With it, a user can have three kinds of unwanted material removed from a video: silences, filler words and mistakes. One request to Claude covers all three.